A corporate finance manager is tidying a forecast before a board meeting. Some losses show minus signs, some amounts carry cents, and nobody can tell whether a column is in thousands or millions.

The number format standards of the 3-statement-model skill, in Anthropic's anthropics/financial-services repository on GitHub, give one rule for each case. Negative values go in parentheses, not behind minus signs. Currency has no decimals for large figures and 2 decimals for per-share figures. Percentages are shown to 1 decimal place. Headers are bold with a bottom border, and a units row sits below the headers, stating things like $ millions or %.

Following these, the manager writes a loss of 120 as (120), keeps two decimals on earnings per share, and adds the units row so each column states its scale.